Two hundred dental-supply wholesalers use an inventory chatbot built on Claude through Amazon Bedrock, and its onboarding job creates a Bedrock project for every new account. Most of these accounts never use Enterprise Frontier Safeguards (EFS), which keeps retained prompts and responses in customer-controlled storage.

Those projects are unnecessary. On Bedrock, a platform (a company serving Claude to its own end customers) needs a project only for end customers who use EFS. For the rest, it sends only the ID of the user profile that identifies the end customer to Anthropic. In the Anthropic Python SDK, that means omitting the project header:

```python
from anthropic import AnthropicBedrock

client = AnthropicBedrock(aws_region="us-east-1")

message = client.messages.create(
    model="us.anthropic.claude-fable-5-2",
    max_tokens=128,
    messages=[{"role": "user", "content": "Hello"}],
    user_profile_id="uprof_011CZkZCu8hGbp5mYRQgUmz9",
)
```

Serving these customers Claude Fable models or Claude Opus 5.6 also requires the account's retention mode to be `aws_review` in each Region used.